Dev, a freelance developer, wonders whether a bland mockup from Claude means starting over by hand or just asking differently. Anthropic's answer, in its November 12, 2025 article "Improving frontend design through Skills," is that Claude is highly steerable with the right prompting. Instructions as short as "avoid Inter and Roboto" or "use atmospheric backgrounds instead of solid colors" improve results immediately, the article says. Anthropic treats this sensitivity as a feature, since it lets Claude adapt to different design contexts, constraints and tastes.

There is a catch. The more specialized a task is, the more context the prompt must carry. For frontend work, effective guidance covers typography principles, color theory, animation patterns and background treatment, so Dev needs to state the defaults to avoid and the preferred alternatives along each of those dimensions.